Suppose a tool built with the beta helper `betaZodTool` in the Anthropic TypeScript SDK fails with the message "Lookup failed", and that message ends up as a text content block even though the code never used `ToolError`, the SDK's class for reporting tool failures. That is the expected treatment of a plain JavaScript `Error`: if `run`, the tool's executing function, throws one, the error's message becomes text content.

```typescript
run: (input) => {
  throw new Error("Lookup failed"); // message becomes a text content block
}
```